**Q: A colleague told me to install the Anthropic Terraform provider only from `anthropics/anthropic`, because a copy from somewhere else could see our keys. Is she right, or just being cautious?**

She is right. `anthropics/anthropic` is the only official source address for the Anthropic Terraform provider. The reason it matters is that a provider runs with access to your Anthropic credentials, so one installed from any other address could read them.

The address is the `source` value in your `required_providers` block, and it should read exactly like this:

```terraform
anthropic = {
  source = "anthropics/anthropic"
}
```

For a configuration with that value, `terraform init` installs the provider from the Terraform Registry.